**Estimating a bill when prompt caching is on**

One flat rate for all input gives the wrong total for a cached Claude API request, because input tokens fall into three price groups. Storing tokens in the prompt cache carries a premium, at roughly 1.25x, and that group is counted in `usage.cache_creation_input_tokens`. Reading tokens back is discounted by an amount that depends on the model in use; `usage.cache_read_input_tokens` holds that count. Tokens that bypass the cache are billed at the full rate and are reported as `usage.input_tokens`.